A tutoring company's arithmetic drill app sends word problems to the Claude API and gets back a single number. The developer plans to test a new prompt by having a second model read and score every answer, and the projected bill looks steep.

An eval (a set of inputs, a runner that feeds them to the app, and a grader) should use the cheapest grading method that genuinely measures what the app's owner cares about and matches the output's shape. The deciding question is whether the output space is constrained or open-ended. A number is constrained, so a programmatic exact-match check measures the answer itself, deterministically and for free. If the app later adds free-form explanations of each solution, those have many valid phrasings. A programmatic check would be brittle there, and a judge that reads the output is the fitting grader.